**Running out of room mid-analysis**

An astrophysics doctoral student works with Claude on telescope survey data in sessions that stretch across the afternoon. She keeps reaching her usage limit partway through and has started chopping the work into small pieces spread over several days.

Her group is on the Claude Team plan for scientists, the discounted Team subscription for verified academic and non-profit research groups, and she holds a Standard seat, which is free. A Premium seat addresses her problem: it adds five times more usage and higher limits for long-running analyses. It costs $15 per user per month, or $180 per user per year with annual billing, during the 12 months of discounted pricing.

Both seat types include Claude Science, Claude Code, and Claude Cowork, so her case for asking the lab for Premium rests on usage and limits.